A travel blogger already chats with Claude to plan her posts and is tired of copying its suggestions into Instagram by hand. She asks whether Claude could do the work on her account itself. ChatPlace, an AI growth platform for creators, built an MCP connector for this purpose, a link that lets Claude act directly inside Instagram. Anthropic's case study of the company says a creator can ask Claude to research their audience, build an automation or analyze content performance. The actions execute on the creator's live account, so a request to build an automation produces one on the real account her followers see.